File operations in the Claude Files API, meaning upload, list and delete, carry no charge. The Files API holds files that Messages API requests reference through a `file_id`, and the cost arrives at that later point: file content used in a message is billed as input tokens. A script that uploads a PDF, lists the stored files and removes the PDF pays nothing for those three operations.